**Q: I'm writing a switch on the `check` value of failed External Storage verifications in the Claude API. I figure the list of names isn't closed, so I need a default case. Right?**

Right. In the External Storage beta, the `check` field of `BetaExternalStorageFailedCheck` names the verification check that failed, and new names may be added, so your switch can meet a value it doesn't know. One listed value also needs thought: `other` stands for a check that the API does not name.

Branching is the field's purpose. A value such as `versioning` is a name with no data of its own, so there is nothing to parse out of it. The explanation of what failed and how to fix it is in the object's `message` string.